Claude Haiku 5.5 is the Claude model that offers the fastest response times while maintaining high intelligence, which suits it to speed-critical applications. On the Claude API, its model ID is `claude-haiku-5-5`. In the Anthropic Python SDK, that ID goes in the `model` argument of a `client.messages.create` call:

```python
model="claude-haiku-5-5"
```